Version 2.0 of Anthropic's Sales plugin, published in the GitHub repository anthropics/knowledge-work-plugins, grew the plugin from 9 skills to 36. The new skills cover deal reviews, close plans, stakeholder maps, renewals, customer health, lead routing, CRM (customer relationship management) updates, meeting booking, inbox sweeps and team pipeline views.